**Q: `/code-review` plugin: are the agents supposed to check their tools before starting?**

They are told not to. The `/code-review` command in the code-review plugin (anthropics/claude-plugins-official) sets assumptions that apply to all agents and subagents. The first reads: "All tools are functional and will work without error. Do not test tools or make exploratory calls." Claude has to make this clear to every subagent it launches. The second assumption is that a tool is called only if it is required to complete the task, and that every tool call should have a clear purpose. One piece of preparation is requested: the command's notes tell Claude to create a todo list before starting.